**Is there a special endpoint for asking Claude questions about an uploaded file? A complete Ruby example would help.**

No special call is involved. In the Anthropic Ruby SDK you use the regular `client.messages.create` and put two blocks in one user message: one that references the file from the Claude Files API, and one text block with your request. In this example, `file` comes from an earlier `client.files.upload` (SDK 1.64.0 or later, no beta header):

```ruby
message = client.messages.create(
  model: :"claude-opus-5-6",
  max_tokens: 16000,
  messages: [{
    role: "user",
    content: [
      { type: "document", source: { type: "file", file_id: file.id } },
      { type: "text", text: "Summarize this document." }
    ]
  }]
)
```

The request goes to `claude-opus-5-6` with `max_tokens` set to 16000. Replace the text block's wording with whatever you want to ask about the document.